The Fast Decision Tree of the Video SDK Windows runbook, in the partner-built Zoom plugin of anthropics/knowledge-work-plugins, links symptoms in a Zoom Video SDK app to their likely causes. Its second and third branches are:

- "Media state stuck -> listener binding/order issue or permission/device problem."
- "Inconsistent behavior after update -> wrapper/native SDK version mismatch."

The first of these offers two candidate explanations, while the second names one, a version difference between wrapper and native SDK.